**Decision guide: does the Kotlin LSP plugin match a project?**

Five checks compare a project's needs with what the Claude marketplace listing for the Kotlin LSP plugin describes.

**1. Which files does the project contain?** Kotlin LSP includes a single skill, named `kotlin-lsp`, and that skill's description names two file extensions: `.kt` and `.kts`. A project with files of either kind falls within the described scope.

**2. What should Claude be able to find out about the code?** The listing presents the plugin as real-time Kotlin code intelligence for Claude. It covers instant diagnostics (called "instant error detection" in the skill's description), go-to-definition for finding where a name is defined, find references for finding where a name is used, and type info.

**3. What provides those capabilities?** Both the plugin's summary and the description of the `kotlin-lsp` skill say that the code intelligence comes via kotlin-language-server.

**4. What is known about the developer?** The marketplace shows a developer tier on the listing, and the tier for Kotlin LSP is Verified. A Verified plugin is one that comes from a developer whose identity Anthropic has verified.

**5. Where is it filed, and what triggers it?** Kotlin LSP appears under two marketplace categories, Engineering and Code, and its listing carries an "Add to Claude" link. The skill's description gives trigger phrases, the wordings it is meant to trigger on, and "kotlin lsp" is one of them.

As an example, a developer who wants Claude to find every use of a function across `.kt` files is asking for find-references, one of the four capabilities that the `kotlin-lsp` skill describes.